**With Claude Managed Agents, do I have to save the conversation and the agent's working state myself in case a job pauses halfway?**

The service keeps that state for you. Claude Managed Agents (beta) is stateful by design. A session, meaning a running agent instance working on a task within an environment, is long-running and picks up cleanly after a pause. Three kinds of data are stored server-side: the conversation history, the sandbox state, and the outputs. The service also retains the event history, the messages exchanged between your application and the agent, and you can fetch all of it. This storage has a data-handling consequence: Managed Agents is not currently eligible for Zero Data Retention (except self-hosted Managed Agents under Legacy ZDR) or HIPAA BAA coverage.